**Method over architecture in agent design**

Anthropic's October 22, 2026 article "Building agents: When to fold subagents into your main agent loop" closes with an argument about how long design advice lasts. Models evolve, and Anthropic's understanding of how best to use them evolves too, along with its best-practice guidance. The article concludes that any single architecture matters less than the principle behind it, which it states as "measure, change one thing at a time, and keep what holds up."

Subagents are presented as a case in point. These are agents with their own context window, tools and instructions, orchestrated by a coordinator. The article's claim is that as models become more capable and agents run for longer, a larger share of a system's subagents can be skills and tools used by one main agent loop. A team does not have to make that transition all at once.

The recommended process matches the three parts of the principle. Measuring corresponds to building a small end-to-end eval. Changing one thing corresponds to folding in a single subagent. Keeping what holds up corresponds to the decision rule: the component stays a subagent only if the folded version scores worse. The team then repeats the cycle.

Anthropic also provides tooling for this work. Its migration kit links the Claude API skills `/claude-api build-eval`, `/claude-api prompt-audit`, `/claude-api hillclimb` and `/claude-api cost-optimize` into a single guided workflow for assessing multi-agent systems and moving them to one loop. A demo on a mock system comes with the kit and can be tried before the kit is run on a real agent.